Tool names such as `get_theme_info`, `get_presentation_colors`, `edit_colors` and `change_fonts`, together with `checker_fix`, `checker_scan` and `brand_check`, show up in the tool list of a PowerPoint plugin in the Claude marketplace. That plugin is auxi, whose stated abilities include checking a deck against an organization's brand guidelines and correcting fonts and colors that are off-brand.